A two-person team makes booking software for yoga studios, and Priya, who handles product, is staring at a long backlog. Her largest account has also asked for something no other studio needs. She has to decide what goes into next quarter's plan.

SuperMe, a plugin in the Claude marketplace on claude.com, includes a skill named `choose-what-to-build`. The plugin's listing says it is meant for when the user is prioritizing features or a roadmap, which describes both of Priya's problems. The listing gives three casual questions as examples: "what should we build next", "40 feature requests, how do I prioritize" and "customer wants a custom feature, build it".

Priya can select "Add to Claude" on the SuperMe listing and ask in similarly loose words. Her backlog resembles the second example, and the one-off request from her largest account resembles the third.